Henrik maintains a small dashboard showing how requests for more Claude usage credit were decided. It handles granted requests well but throws an error on rejected ones, because one function reads `amount` from both.

The two outcomes have different shapes in the Claude Compliance API feed, `GET /v1/compliance/activities`. A rejection is recorded as `extra_usage_spend_limit_increase_request_denied`. It has an optional `requester_user_id` and an optional `spend_limit_increase_request_id`, the tagged ID of the request that was denied. Unlike `extra_usage_spend_limit_increase_request_approved`, it has no `amount` field and no `spend_limit_id` field.

Branching on the activity type in his Python code fixes the crash:

```python
if activity.get("type") == "extra_usage_spend_limit_increase_request_denied":
    who = activity.get("requester_user_id")
    request_id = activity.get("spend_limit_increase_request_id")
```

The dashboard can show who was turned down and which request it was, but this activity carries no figure to display.